# How the social studies mapping fills `differentiation.json`

The `k12-lesson-differentiation` skill, published in the anthropics/k12-teacher-skills repository, adapts an existing lesson into tiered versions for students below, at and above proficiency level. When the subject is social studies, the skill loads the reference file `references/social_studies.md`, which includes a mapping from lesson content to fields in a file called `differentiation.json`.

The mapping has a fixed scope. Every path through the skill writes it into `differentiation.json`, at the step labeled 5a. Apart from that, the mapping decides what content appears and which page carries it. It never decides layout.

Several of its fields identify the lesson, and their names begin with `shared`:

| Field | Value for a social studies lesson |
|---|---|
| `shared.subject` | `"Social Studies"` |
| `shared.standard_code` and `shared.standard_text` | The C3 or state standard, verbatim |
| `shared.anchor_task` | The essential/compelling question |

The subject field holds a fixed string, `"Social Studies"`. The two standard fields are copied word for word, so a shortened or reworded standard does not meet the rule. They may hold either a state standard or a C3 standard. The same reference file describes the C3 Framework as an inquiry design framework rather than a standards document, and it tells Claude to defer to state standards for what students must know and be able to do.

In social studies, `shared.anchor_task` stores the lesson's essential or compelling question. The teacher plan template in the same file lists that essential question among the things that are preserved across tiers.